At a company whose lawyers use its own product all day, a product head wants their ideas turned into working features but doubts they will move into unfamiliar developer software. Crosby's approach, reported in "The Claude Code guide for startups" (August 20, 2026), reversed the direction. The team did not bring lawyers to Claude Code. It brought Claude Code to the lawyers by connecting it to the tools and operating systems they were familiar with and worked in every day.

Ryan Daniels, Crosby's co-founder and CEO, explained why the lawyers' input matters: "The lawyers have the best product insights, because they are the users." He also said that Claude Code changed what it meant to be a lawyer at Crosby. Following that model, the product head would list where the lawyers already work and connect Claude Code there.